**What to put down as the name**

Grace handles onboarding at a firm that resells Claude access to other companies. For most clients she has the company's name on file, but a few came through a partner and she doesn't know it yet. She asks whether she has to wait before registering them with the Claude API.

She can go ahead. The `name` parameter of `POST /v1/user_profiles` is optional for all profiles. It holds the real-world name of the company or individual the profile represents, up to 255 characters. For a profile whose `access_type` is `passthrough`, meaning a company the platform resells Claude access to, it is that company's name where known.

```json
{
  "access_type": "passthrough",
  "name": "Bluegate Surveying"
}
```

For the clients she cannot name, Grace leaves `name` out of the request body.